A developer is moving a recipe chatbot from hand-written HTTP calls to the Anthropic TypeScript SDK. The old code attached an API version to every request, and the developer wonders where that value belongs now.

Normally it belongs nowhere in the application code. The SDK automatically sends the `anthropic-version` header, set to the API version for the installed major version of the SDK.

An override is available per request. Passing a `headers` object in the second argument of `client.messages.create()` replaces the value:

```typescript
const client = new Anthropic();

const message = await client.messages.create(
  {
    max_tokens: 1024,
    messages: [{ role: "user", content: "Hello, Claude" }],
    model: "claude-opus-5-6"
  },
  { headers: { "anthropic-version": "My-Custom-Value" } }
);
```

The override carries a risk: it might result in incorrect types and other unexpected or undefined behavior in the SDK. Unless the chatbot needs a different value, the developer can drop the old header code.